ClassDojo's photo-based roster import is a Claude-powered feature that lets teachers snap a photo of a class roster, or an entire school directory, instead of entering student information manually. It makes sense of different data structures and matches and updates existing records. Anthropic's case study says the feature reduces roster setup from 20-30 minutes to seconds, and that ClassDojo has seen teachers create a half-dozen full classes in under two minutes.